"Findings back to fixes" is a capability of Cosmos by Harness, the software factory platform listed in the Claude Marketplace, and it deals with problems found after code ships. The listing names three kinds of finding: a vulnerability, a failed test and a regression. When one of them turns up, Cosmos prepares a correction and then verifies that correction against the required checks.